**Building fixtures for my Claude Managed Agents grant verifier. What should a mock header look like, and should a test with an extra made-up claim pass or fail?**

A workload authorization grant (beta, available by request) is a JWT that identifies an agent and its organization to your token endpoint. A decoded header looks like this:

```json
{
  "alg": "ES256",
  "typ": "oauth-wag+jwt",
  "kid": "key-..."
}
```

`typ` must be `oauth-wag+jwt`, `kid` identifies the issuer's signing key, and `alg` must equal that key's `alg`, which is currently `ES256`. Your extra-claim test should pass, assuming all the other checks do: a verifier ignores any claims in the grant that it doesn't recognize.